The official Claude Code plugin marketplace offers code intelligence plugins for TypeScript, Python, Go, Rust, and other common languages. A code intelligence plugin links Claude to a language server so that it can jump to definitions, find references, and surface type errors. Every such plugin has a prerequisite: the language server binary for its language has to be on the machine of each developer who uses it.